Sofia maintains an internal monitoring tool at an insurance broker. It already fetches agent runs from AWS, and she is adding Google Cloud. Her helper function always attaches the workspace ID as a header, and she planned to reuse it unchanged with a new hostname.

The two platforms place that ID differently in their examples for List Sessions, the beta Claude API endpoint (`GET /v1/sessions`) that lists Managed Agents sessions. On Google Cloud (Anthropic managed), the project and the workspace ID are both part of the URL path:

```
https://claude.googleapis.com/v1/projects/$ANTHROPIC_GOOGLE_CLOUD_PROJECT/locations/global/workspaces/$ANTHROPIC_GOOGLE_CLOUD_WORKSPACE_ID/invoke/v1/sessions
```

On Claude Platform on AWS, the path is only `/v1/sessions`, and the workspace ID goes in a header:

```bash
-H "anthropic-workspace-id: $ANTHROPIC_AWS_WORKSPACE_ID"
```

Sofia gives her helper two branches. The Google Cloud branch builds the path from the project and workspace ID, and the AWS branch sets the header.